Kwame, a DevOps engineer, got an HTTP 403 back while testing his organization's encryption key against the Claude API. His handler lumped every non-200 reply into one "request failed" message, which told him nothing.

The Validate External Key endpoint (`POST /v1/organizations/external_keys/{external_key_id}/validate`), which checks an external key config against the customer's KMS (key management service), has one error code of its own: `sandbox_egress_restricted`, returned with HTTP status 403. The code sits in the response body at `error.details.error_code`. Beyond that, this endpoint can return the general HTTP errors that any Claude API method can return.

Kwame updates his handler so that on an error response it reads `error.details.error_code` from the body. When the value is `sandbox_egress_restricted`, it logs that code by name, and any other error falls through to his general HTTP error handling.